"No silent supplement" is a rule in the dpa-review skill of the privacy-legal plugin, in Anthropic's claude-for-legal repository. It applies when the configured legal research tool returns few or no results for a regulatory floor, such as a breach window, transfer-mechanism requirement or subprocessor-change rule. Claude is told to report what was found and stop, not to fill the gap from web search or model knowledge without asking. It then offers four options: broaden the search query, try a different research tool, search the web with results tagged `[web search — verify]`, or flag as unverified and stop.